"I want the key to go into the auth header and nowhere else in the request," says a developer whose inventory-tracking agent calls a supplier's API from a Claude Managed Agents sandbox. The key lives in a vault, the Managed Agents credential store, as an `environment_variable` credential. The sandbox holds an opaque placeholder, and the real value replaces it when the request leaves.

The field for this is `injection_location`. It is optional, sits next to `networking` inside `auth`, and takes two booleans, `header` and `body`. An excerpt of `auth` (the host is an example):

```json
"networking": {
  "type": "limited",
  "allowed_hosts": ["api.supplier.example"]
},
"injection_location": { "header": true, "body": false }
```

Each boolean says whether the placeholder is swapped for the secret in that part of the outbound request. Headers and body are the only two locations; a secret in the URL path is never substituted.